**Q: Our MCP interest group agreed on an approach last week, so that's now binding, right?**

No. Interest groups in the Model Context Protocol (MCP) project decide by rough consensus, and their decisions are non-binding. Binding decisions come from working groups, and only within the working group's own scope. A working group gets there in a set order: it tries lazy consensus first, moves to a vote next, and uses escalation after that. Your interest group's agreement still has a use, since interest groups give recommendations and input to working groups and to Specification Enhancement Proposals (SEPs), but it does not settle the matter by itself.